**Q: I opened the TypeScript MCP server quickstart for Claude Managed Agents and can't find an `agents/` folder or `setup.sh`. I'm guessing it doesn't create agents at all?**

You guessed right. The `managed-agents/mcp-server-typescript` quickstart in anthropics/claude-quickstarts has neither because the server drives the agents already in your workspace. The one resource it creates is an environment, which sessions boot from, defined in `environment.yaml`. If your workspace has no agents yet, go to a sibling quickstart such as `../slack` or `../chat-sdk` and run its script first:

```bash
./agents/setup.sh
```

The MCP server then has agents in the workspace to list and run.